A developer is building an internal assistant for a logistics company on the Claude API. The agent can reach shipment tracking, invoicing, fleet maintenance, warehouse stock and dozens of other systems, each exposed as a tool. A typical question such as "where is this pallet?" touches only two of them, yet every request carries the full definition of every tool.

Tool search fits this shape of problem, where many tools are available but only a few matter for any one request. With it, Claude searches the tool set and loads just the schemas that are relevant. A schema is the description of a tool's name and arguments. The developer no longer has to place all of those schemas in context upfront: the pallet question brings in the tracking and stock definitions, and the invoicing and maintenance definitions stay out until a request needs them.